**Our team makes ads and packaging for a product launch. Which Krea skill in Claude covers that work?**

That work falls under krea-marketing, a skill in the Krea plugin listed in the Claude marketplace. Its description says to use it for marketing and paid-social creative. On the product side, the description names packaging design and mockups, product photoshoots and marketplace cards. For advertising, it names static, UGC (user-generated content) and video ads, campaign key visuals and ad storyboards. Product launches are listed as well, so a launch that needs a packaging mockup, a key visual and a set of video ads sits within the scope of krea-marketing.